**Claude just posted "You've reached a Claude Tag spend limit" in our Slack thread. Does that mean the whole company is out of budget?**

Not necessarily. The message means usage hit a spend limit that an admin set, and that limit can apply either to the whole organization or to just the channel you're in. Claude Tag uses the same wording for both cases:

> You've reached a Claude Tag spend limit. A Claude.ai organization owner can raise it in Claude.ai admin settings. Once the limit is raised, mention me to retry.

You can't tell from that text alone which cap you hit. It may be only your channel's limit, or it may be the organization's.